An industry report tells a corporate development manager that a market worth $22.1bn in 2024 will reach $55.0bn in 2030, growing 16.4% a year. Before repeating that to his board, he wants to confirm the three numbers agree.

The Calculation Verification Reference in the pitch-deck skill of Anthropic's Pitch Agent plugin (repository anthropics/financial-services) uses these very figures for its projection check. CAGR stands for compound annual growth rate.

```
Future Value = Present Value × (1 + CAGR)^n
```

Present Value is the current or base-year market size. CAGR goes in as a decimal, so 16.4% becomes 0.164. The exponent n counts the years between base and target year: 2024→2030 is 6, and 2025→2030 is 5.

```
Verify: 22.1 × (1.164)^6 = 22.1 × 2.488 = 55.0 ✓
```

The result matches the claimed $55.0bn, so the projection holds.